**Already at `limit=5000` on the Compliance API Activity Feed and one hour can still hold more. How do I get the remainder?**

Since 5,000 is the maximum page size, page within the window. A response with `has_more: true` means the window might hold more than one page. Repeat the request with that response's `last_id` as `after_id`, and stop when `has_more` is `false`:

```text
loop:
  page = GET /v1/compliance/activities (same created_at.gte, created_at.lt and limit, plus after_id once set)
  store(page.data)
  if not page.has_more: break
  after_id = page.last_id
```

Pass the value along unchanged, because cursor values are opaque strings that must not be parsed. The alternative is a smaller time window, such as 15 minutes instead of an hour; check `has_more` there too.